Brand discovery is meant to keep going when one connected platform answers with permission errors. As an illustration, if Confluence returned such errors while Notion and Google Drive were also connected, Claude would be expected to record the gap and carry on with those two. The rule appears among the error-handling instructions of `discover-brand`, a skill in Tribe AI's Brand Voice plugin.